**Troubleshooting an outside counsel review in Claude Cowork**

In this workflow Claude Cowork flags off-pattern law firm billing entries, builds a variance table of matters drifting against budget, and drafts talking points for a partner call.

**The review misses matters or invoices.**
Check where the data came from. A spreadsheet holds only what someone entered. Have Claude pull from the matter system through the iManage or NetDocuments connector, which brings every matter and invoice into the review.

**Flags reflect generic billing rules.**
Confirm that the prompt says "off-pattern against our billing guidelines". That phrase points Claude at your own rules, such as your block-billing or staffing rule. Also confirm that the guidelines are available: they belong in one folder on your machine alongside the matter budget tracker, selected with **Add folder** in the Claude desktop app.

**You can't find the output.**
Look in that same working folder. Claude writes the variance table and talking points back to the folder it reads from.

**The draft doesn't sound like your team.**
Drop an earlier partner-review memo into the folder, and Claude follows its structure and tone.

**You don't know which entries are safe to raise.**
Add "flag anything you're not confident about" to the prompt, then verify the flagged entries against the invoice.

**A scheduled run couldn't use the local folder.**
A scheduled task can reach a folder on your computer only when the computer is on and awake and the Claude desktop app is open.